Delaying a Google Calendar meeting by 30 minutes, producing a Canva one-pager out of a discussion about a client pitch, and getting the day's emails summarized with draft replies to the most critical messages can each be requested by speaking. Anthropic offered these examples on July 23, 2026, under the heading "From talking to doing," to show that Claude's voice mode carries out actions in connected tools once the user has decided what to do.